**Q: Checking my understanding: in the Anthropic SDK for Python's aiohttp transport, a real connect timeout still gets mapped to `httpx.ConnectTimeout`?**

Yes. The SDK's vendored (copied-in) httpx-aiohttp `transport.py` maps `aiohttp.ConnectionTimeoutError` to `httpx.ConnectTimeout` in `AIOHTTP_EXC_MAP`, its table of aiohttp-to-httpx exception mappings. Upstream httpx-aiohttp 0.2.0 has no entry for `aiohttp.ConnectionTimeoutError`; Anthropic PBC added one so that a connect timeout keeps the exception type that upstream gives it. This entry accompanies a second edit to the table, in which `aiohttp.ClientConnectionError` maps to `httpx.ConnectError` instead of upstream's `httpx.ConnectTimeout`. The stated aim of the two changes is that a connection that fails without timing out is not reported as a timeout.